**Does the Claude Code installer respect XDG variables?**

*I've had custom XDG directories set for years, and I figured Claude Code would ignore them and use `~/.local/share` and `~/.cache` regardless.*

It does respect them. On macOS and Linux, four environment variables change where the Claude Code install writes when they're set in your shell:

| If you set | Claude Code writes to | Default it replaces |
| :- | :- | :- |
| `XDG_DATA_HOME` | `$XDG_DATA_HOME/claude/versions/` | `~/.local/share/claude/versions/` |
| `XDG_STATE_HOME` | `$XDG_STATE_HOME/claude/` | `~/.local/state/claude/` |
| `XDG_CACHE_HOME` | `$XDG_CACHE_HOME/claude/` | `~/.cache/claude/` |
| `CLAUDE_CONFIG_DIR` | `$CLAUDE_CONFIG_DIR/.claude.json` | `~/.claude.json` |

The first three are XDG variables. The fourth, `CLAUDE_CONFIG_DIR`, relocates `.claude.json`, the global config file in which the installer records the install method.